**Q: Steps to allow API keys for sensitive Claude Admin API calls?**

An admin does it in the Claude Console:

1. Open the Security page at platform.claude.com/settings/security.
2. Turn on **Allow API keys to perform sensitive actions**.

That lifts the default rule under which no API key can send sensitive actions, meaning Admin API requests such as `POST /v1/organizations/invites` that change access, weaken protections, or move data. A few of them stay closed to Console Admin API keys even then, such as adding an OpenTelemetry destination.

While the setting is on, a leaked key gives its finder the same abilities. Turn it off again on that page once nothing needs it, for instance after your tools have switched to `org:admin` access tokens.